**How do I reach the individual objects on a slide in Claude Slides by keyboard?**

*Tab lands on the whole slide as one thing, and I can't get at the text boxes.*

Press Return (Enter on Windows) to go in. In Claude Slides and Claude Design, things sit inside other things, and Tab reaches the slide, or an artboard's title in a design, as a single stop. Return takes you into a slide, an artboard, or a group, and on a text box it goes in so you can edit. Once you're inside, Tab and Shift+Tab move between the things at the same level. On a slide, Tab doesn't leave the slide, so use Escape to come back out to it.